Signing in to the Claude Console from the AWS Console involves selecting a role, and Admin is the choice for anyone submitting an Enterprise Frontier Safeguards (EFS, beta) application on Claude Platform on AWS. Any Claude organizations previously linked in Anthropic's Verification Portal add a requirement: Organization Admin in each one. That added requirement also holds on Claude Models on Google Cloud (Anthropic managed), where the applying organization's Google Cloud project must grant the applicant `roles/claude.admin`.